Motif analysis of ATAC-seq peaks starts from the consensus set, the peaks that nf-core/atacseq merges across replicates into `consensus_peaks.bed`. In the bio-research plugin's reference for version 2.1.2 of that pipeline (anthropics/knowledge-work-plugins), this file is handed, together with `hg38`, `motifs/` and `-size 200`, to the script `findMotifsGenome.pl`:

```bash
findMotifsGenome.pl consensus_peaks.bed hg38 motifs/ -size 200
```